A veterinary appointment service manages many Claude workspaces and keeps its setup steps in Python scripts. The developer wants one call that tells Anthropic which Google Cloud Storage bucket will hold a workspace's Sealed Safety Data.

That call is the Admin API's registration step for customer-owned storage, a feature of Enterprise Frontier Safeguards (beta). It creates an External Storage, Anthropic's record of the bucket, and leaves Google Cloud untouched. With the Python SDK:

```python
client = anthropic.Anthropic()

storage = client.beta.organization.external_storage.create(
    display_name="Claude retention",
    provider_config={
        "type": "gcp",
        "project_number": "123456789012",
        "bucket_name": "acme-claude-retention",
        "region": "us-east5",
    },
)

print(f"id: {storage.id}")
print(f"status: {storage.status.type}")
```

The developer replaces the project number, bucket name and region with the service's own values. `storage.id` is the identifier that later setup steps use, and `storage.status.type` reports the record's current status.